A release engineer at a game studio is adding a pipeline step that pushes the studio's updated Claude Plugin after each merge. She has to file a request with the IT team for a secret, and she is unsure what kind of credential to ask for.

The step calls Create Plugin Version in the Claude Plugins API, `POST /v1/organizations/plugins/{plugin_id}/versions`, which uploads a new version of an organization-owned Plugin. The credential that it accepts is an Admin API key with the `write:plugins` scope. Her request should state both parts: the key type, Admin API key, and the scope, `write:plugins`.

Once the pipeline holds the key in an environment variable, the call passes it as a bearer token:

```bash
-H "Authorization: Bearer $ANTHROPIC_API_KEY"
```

The studio must be a Claude Enterprise organization, since the Plugins API is offered to no other kind.